**Which Agent Sandbox resources must my cluster serve for the `cma-dispatcher` preflight to pass? I don't run a warm pool.**

It depends on `-claim-mode`. On the claim path (`sandbox_claim`), the preflight checks that `agents.x-k8s.io/<version>` serves `sandboxes` and that `extensions.agents.x-k8s.io/<version>` serves `sandboxclaims`, `sandboxtemplates` and `sandboxwarmpools`. It also checks that the SandboxWarmPool's `sandboxTemplateRef` names the SandboxTemplate that the other checks inspect, because CMA session pods come from the pool's template.

On the direct path (`direct`), where `cma-dispatcher` creates each Sandbox itself without a pool, the API check requires only `sandboxes` and `sandboxtemplates`, and the warm-pool check is dropped. That is the path that fits a setup with no warm pool.